**The Managed Agents sandbox is no place for data that must stay put**

The Claude Managed Agents (beta) sandbox, where `bash` and the file tools run, should not receive data that must never leave it. Security settings such as limited networking and approvals for risky actions bring the risk down but leave some of it in place. One path that remains is the agent's own output: data it is allowed to read can be written into its reply or into tool output.